Differences in capitalization, hyphens, underscores, and word order among `Atlassian MCP server`, `atlassian_MCP`, and `mcp-atlassian` do not produce three separate names in Claude Enterprise connector adoption data. Each of them appears as `atlassian`. The reason is that the connector usage endpoint of the Claude Enterprise Analytics API normalizes connector names across sources, so a report or lookup keyed on the connector name should use the normalized form.